While rehearsing a meetup talk about his concert-ticket alert bot, a developer reviews a slide titled "platform status at a glance." One cell is still blank. He guessed that the part storing fans' logins might have its own HIPAA status, separate from the agent runtime around it.

That part is vaults, the Claude Managed Agents feature that holds one end user's third-party credentials for sessions to reference by ID. Vaults are in beta and require the header `managed-agents-2026-04-01`. Their HIPAA status is "not eligible."

The status is not particular to vaults. HIPAA ineligibility applies to all Managed Agents sub-features, so the slide needs no feature-by-feature breakdown. A single line covers it: Managed Agents, including vaults and every other sub-feature, is not eligible for HIPAA.